A biology teacher, Mr. Okafor, asks Claude Code to publish an interactive cell diagram as an artifact for his class. The HTML file lives on the school's shared server, and he sees `Not published: that file is on a network share`. He wonders whether he has to fix something before the lesson.

It depends on whether he needs that particular file. The full refusal ends with `Publish a file from this session's folders instead.`, which is an instruction to Claude. If a file from the session's own folders serves the purpose, Mr. Okafor has nothing to do. His case is different, because he spent an evening adjusting the labels in the copy on the server. To publish that exact file, he copies it into a folder on his computer's local disk and then asks Claude to publish it again.